**Q: Is there a separate file format for skills that live in GitHub versus the ones you upload through the API?**

There is only one format. A skill that Claude Managed Agents (beta) loads from a mounted GitHub repository uses the same `SKILL.md` format as a custom skill uploaded to your workspace: a directory holding a `SKILL.md` file plus any supporting files. The difference is how the skill reaches the agent. An uploaded skill gets a `skill_*` ID that you list in the agent's `skills` array. A repository skill sits at `.claude/skills/<skill-name>/SKILL.md` at the repository root and is discovered when the session starts, with no upload and no array entry.